Anthropic's mcp-builder skill lists where to load SDK documentation when building an MCP (Model Context Protocol) server. For the TypeScript SDK v2, it says to use WebFetch on the README and also names the full docs index:

```
https://raw.githubusercontent.com/modelcontextprotocol/typescript-sdk/main/README.md
https://ts.sdk.modelcontextprotocol.io/v2/llms.txt
```

The README on the `v1.x` branch is for v1 projects only:

```
https://raw.githubusercontent.com/modelcontextprotocol/typescript-sdk/v1.x/README.md
```

For the Python SDK, it says to load this README with WebFetch:

```
https://raw.githubusercontent.com/modelcontextprotocol/python-sdk/main/README.md
```